A dental office manager named Tunde hears from patients by phone and by text all day, and he wants his AI assistant to see those exchanges so he does not have to retype them. If his office uses Quo, a business phone system, the Quo plugin in the Claude marketplace addresses this. The plugin carries the tagline "Surface call insights and missed opportunities." According to its listing, connecting Quo gives Claude access to a team's customer conversations across three kinds of material: calls, text messages, and contacts. The access depends on making that connection, which starts from the "Add to Claude" link on the listing. Once Tunde has connected Quo, the office's calls, texts and contact records are available to Claude.